**Q: We're moving from the Claude API to Google Cloud. I was told that client-side fallback is generally available on Anthropic's own API but missing on the clouds. True?**

Both halves are wrong. Client-side fallback, where the SDK retries a refused request on models you list, is in beta on the Claude API too, and the cloud platforms have it at that same status. For your move, Claude Models on Google Cloud supports it in both forms, Anthropic managed and Google managed.

The other platforms that offer it, all in beta, are Amazon Bedrock, Amazon Bedrock (bedrock-runtime), Claude Platform on AWS and Microsoft Foundry.